A missing zero data retention (ZDR) approval status on a retrieved Claude API user profile can be caused by the request itself. Certain betas return the profile with the status omitted, which hides whether Anthropic approved the vendor's customer (the end customer). The affected betas are among those whose name starts with `user-profiles-`, and the rule for an approval check is to send none of them.